**Lifecycle of the owner-liveness-sweep baseline**

The `owner-liveness-sweep` action in the anthropics/claude-plugins-community repository checks source availability and verifies owners for the plugin marketplace's external github.com entries. It relies on a baseline of owner logins and GitHub account ids, which passes through these stages.

**Stage 1: adoption.** The `seed` mode exists for initial adoption. It writes a fresh baseline from live results. An owner that does not resolve is reported but is never baselined.

**Stage 2: drift.** New entries merge and bring owners that the baseline does not yet list, while other owners' entries leave the corpus.

**Stage 3: local update.** A maintainer runs the sweep script from the repo root in `refresh` mode, pointing it at the marketplace file and the baseline file:

```bash
MARKETPLACE_PATH=.claude-plugin/marketplace.json \
BASELINE_PATH=.github/owner-baseline.json \
MODE=refresh \
bash .github/actions/owner-liveness-sweep/scripts/sweep.sh
```

**Stage 4: pull request.** The updated baseline goes in through a PR opened after the local run.

**Alongside these stages: tests.** The action's suite is `test-sweep.sh`, wired into validate-plugins.yml next to the suites of the bump action, `bump-plugin-shas`. The suite is hermetic. A PATH-shimmed `gh` stands in for the real command, GraphQL responses come from fixtures, and no network is used.